Always-on adaptive thinking is one of three specifications that Anthropic lists as common to a pair of models announced together, next to a 1M token default context window and 128K max output tokens. One of the pair succeeds Claude Fable 5, and the other is for Project Glasswing participants. They are Claude Fable 5.1 and Claude Mythos 5.1.